Claude Desktop can show three sorts of limit that an LLM gateway reports: a 5-hour limit, a weekly limit and a spend limit. Their `kind` values are `session`, `weekly_all` and `spend`, in that order. Each limit that the gateway has gets its own entry in the `limits` list of the `GET /api/oauth/usage` response, and the other kinds are omitted. Because `limits` is required, a user who has no limit still gets the field, with nothing in it:

```json
{"limits": []}
```